An updated delivery date or today's price is the kind of fixture fact that should settle a judged eval of a shopping or merchant agent, and the judging text names that fact outright. It also spells out accepted variants and stays silent on tone, length, and component order. Its form is a mutually exclusive pair, written "PASS if <condition>. FAIL if <condition>." That is how the commerce-evals skill in the GitHub repository anthropics/commerce-agents specifies the `rubric` key.